**Q: Um, the Compliance API says a teammate's Claude Code limit was updated with `new_limit_usd: 5000`. Did somebody really give them five thousand dollars?**

No, that value is $50. Despite the `_usd` suffix, `new_limit_usd` holds the new spend limit threshold in USD cents, so divide by 100 to get dollars.

The field belongs to `workspace_member_spend_limit_updated`, the activity that `GET /v1/compliance/activities` returns when the amount of a per-member Claude Code spend limit is updated. `new_limit_usd` is an optional number and can be null. To see which limit changed, use the other optional fields on the activity: `account_id`, `spend_limit_id` and `workspace_id`. If a report of yours displays this number directly as dollars, it overstates each limit a hundredfold.